**How to express a scroll in the Claude Messages API computer toolset**

The `scroll` action of the computer toolset in the Claude Messages API takes an input of type `ComputerScrollInput`. It has four fields, which can be settled one at a time.

1. **Choose the direction.** `scroll_direction` is a `ComputerScrollDirection`, which accepts `"up"`, `"down"`, `"left"` or `"right"`.
2. **Choose the distance.** `scroll_amount` is a number that counts "clicks" of the scroll wheel.
3. **Decide where the scroll happens.** `coordinate` is optional and may be null. When it is present, it is an array of exactly two numbers, (x, y), where x is pixels from the left edge and y is pixels from the top edge. When it is omitted, the screen scrolls at the current cursor position.
4. **Decide whether any keys are held.** `text` is also optional and nullable. It names a key combination to hold down during the scroll, such as `"ctrl"`, `"shift"` or `"ctrl+shift"`.

An input with only a direction and an amount scrolls wherever the cursor currently is:

```json
{"scroll_amount": 3, "scroll_direction": "down"}
```

This one scrolls up five clicks at a point 400 pixels from the left and 300 from the top, with the control key held:

```json
{
  "scroll_amount": 5,
  "scroll_direction": "up",
  "coordinate": [400, 300],
  "text": "ctrl"
}
```

The action's description carries one warning: "Do NOT use PageUp/PageDown to scroll." The `mouse_move` action uses the same two-number `coordinate` format, but there the field is not marked optional.